Microsoft Foundry, the Claude API, and Claude Models on Google Cloud are among the platforms that support context editing with the Messages API. Google Cloud counts twice, because the Anthropic managed variant and the Google managed variant are each supported. The status on all four is beta. Context editing is the Claude feature that clears specific content from conversation history on the server, using tool result clearing, thinking block clearing, or both strategies configured independently.